An operator who wants a self-hosted Claude Managed Agents server to test its inference credential more often than every 60 seconds can shorten the gap, down to a floor of five seconds. The inference credential is the one the server presents to its model provider, and the result of each test feeds the readiness probe. The key to change is `health.check_interval`, or `CMA_HEALTH__CHECK_INTERVAL` in the environment, with a default of `60s` and a minimum of `5s`.